**Q: In the Zoom plugin's RTMS media handshake example, does `sample_rate: 1` mean 16kHz? And what do the other audio numbers stand for?**

Yes, `sample_rate: 1` selects 16kHz. The example comes from the RTMS lifecycle guide in the partner-built Zoom plugin in anthropics/knowledge-work-plugins, where the media handshake asks for audio plus transcript with `media_type: 9`. Most of the audio settings inside `media_params` are codes: `content_type: 2` is RAW_AUDIO, `channel: 1` is mono, `codec: 1` is L16 (PCM) and `data_opt: 1` requests the mixed stream. The last one, `send_rate: 20`, gives 20ms chunks.

```javascript
audio: {
  content_type: 2,          // RAW_AUDIO
  sample_rate: 1,           // 16kHz
  channel: 1,               // Mono
  codec: 1,                 // L16 (PCM)
  data_opt: 1,              // Mixed stream
  send_rate: 20             // 20ms chunks
}
```